**Briefing: minimum standards for guidelines produced with the Brand Voice template**

The Brand Voice plugin, built by Tribe AI for Claude Cowork and kept in Anthropic's knowledge-work-plugins repository, ships a template for generated brand voice guidelines. That template closes with usage notes, and a reviewer can check a draft against them.

**Identity table.** "We Are / We Are Not" is the table that pairs each voice attribute with what to avoid. Four rows is the floor, and the ideal range is 5 to 7.

**Tone coverage.** The tone matrix shows how formality, energy and technical depth adjust by context while the voice stays constant. At minimum it should cover cold outreach, proposals and social media.

**Examples.** All examples must have source attribution. This includes both halves of "Content Examples": the "Excellent Examples", each a full piece annotated with what makes it on-brand, and the "Examples to Avoid", each a full piece annotated with what is off-brand and how to fix it.

**Unresolved points.** Every open question raised for the team must include an agent recommendation, meaning a suggested resolution. That line sits between a description of the ambiguity ("What was found") and the specific decision requested ("Need from you").

**Empty headings.** Where no data exists, the draft should drop the heading and its content instead of carrying unfilled placeholders.

A draft with three identity rows, a tone matrix lacking social media, or an unattributed example would fall short of these notes.